Claude Haiku 4.5, the predecessor of Claude Haiku 5.5 on the Claude API, can still be called. It accepts up to 200K tokens of context and produces at most 64K tokens of output. Thinking on this model is manual extended thinking, which the developer configures through `budget_tokens`. The `effort` parameter does not exist on Claude Haiku 4.5, so it cannot be used to tune how much the model thinks.